Aisha's team writes services in Go and maintains a home-made helper process that checks the shape of agent tool calls. She would like to replace it with something standard and test it from a terminal, so she needs to know which pieces are furthest along.

The relevant effort is the Model Context Protocol (MCP) Interceptors Working Group, which plans interceptors as components that validate or transform agent context. As of its charter dated 2026-04-21, three items were In Progress: the reference implementation in the Go SDK, the one in the C# SDK, and sample interceptors for PII redaction, schema validation, and audit logging. Two items were only Ideating: a common interceptor sidecar runtime and a CLI client for interceptor invocation and testing. The Go and schema validation work was under way, while replacements for her helper process and terminal testing were still ideas.